At most 500 members come back from a List Compliance Group Members request in the Claude API when the caller specifies no result cap. That ceiling can be lowered as far as 1 or raised as high as 1000. A client that wants the largest page allowed would call:

```
GET /v1/compliance/groups/{group_id}/members?limit=1000
```

The optional query parameter that controls this maximum is `limit`, and it takes a number.